**How far back can `starting_at` go on `/v1/organizations/analytics/usage`?**

Two limits apply on this beta Claude API endpoint for token usage. First, `starting_at` can't be earlier than 2026-01-01T00:00:00Z. Second, on the first page of a request, it has to fall on a UTC day no more than 456 days before the current UTC day. Your value must satisfy both.

The parameter is required and marks the inclusive start of the range, so usage at that exact moment is counted. Send it as an RFC 3339 timestamp that is timezone-aware, meaning it carries a `Z` or an offset:

```
GET /v1/organizations/analytics/usage?starting_at=2026-06-01T00:00:00Z
```

A bare date such as `2026-06-01` doesn't fit that format.